**Worked example: following an engineering lead through a session (Claude Managed Agents, Python SDK)**

A team wants one agent to coordinate, another to review code, and a third to write tests. This is the specialization pattern, where work is routed to agents with domain-focused prompts and tools. It is one of three patterns that work well in Claude Managed Agents (beta), alongside parallelization and escalation. With `reviewer_agent` and `test_writer_agent` already created, the team defines the lead using the `multiagent_20261001` type (not offered on Amazon Bedrock):

```python
lead_agent = client.beta.agents.create(
    name="Engineering Lead",
    model="claude-opus-5-6",
    system="You coordinate engineering work. Delegate code review to the reviewer agent and test writing to the test agent.",
    tools=[{"type": "agent_toolset_20260401"}],
    multiagent={
        "type": "multiagent_20261001",
        "subagents": {
            "type": "enabled",
            "predefined_agents": [
                {"type": "agent", "id": reviewer_agent.id},
                {"type": "agent", "id": test_writer_agent.id},
            ],
        },
    },
)
```

Suppose a session runs this agent. The lead's activity shows up in the primary thread, the session-level event stream.

When the lead delegates a review, a new session thread is spawned for the reviewer. That thread is a context-isolated event stream with its own history. Delegating to the test writer spawns another. All three agents use one sandbox, one filesystem, and the same vault credentials.

Later, the lead may want a second look from the reviewer. It can send a follow-up to the same subagent, whose persistent thread retains all earlier turns.

The list does not confine the lead to these two specialists. Inline agents (unsaved agents defined during delegation) and dynamic workflows (background programs that run many agents) remain enabled by default. If the lead starts a workflow run, that run creates threads too.